External authorization via URL mode elicitation, defined in the Model Context Protocol (MCP) 2026-07-28 specification, lets an MCP server gain access to a third-party service by directing the user to an external URL. The user completes the OAuth flow directly with the third-party authorization server. That authorization server then redirects back to the MCP server, which securely stores the third-party tokens, bound to the user's identity. Future MCP requests can use these stored tokens for API access to the third-party resource server.